One wrapper script at a game studio has grown ugly. It detects whether it is running on Windows, macOS or Linux and then calls a different program to produce the status line in Claude Desktop. Dev, the tools engineer, wants the app to make that choice itself.

Claude Desktop v4.16336.0 (2026-11-03) gave the managed `sessionStatusLine` setting a new member, `platformOverrides`. It sets a different program for `win32`, `darwin` or `linux`. Devices on a system that Dev leaves out run the setting's own program, so he only needs overrides for the systems that differ.

Timing matters for his rollout. An older version rejects the whole `sessionStatusLine` setting when `platformOverrides` is present and shows no status line at all. Dev should add the member only after all devices are updated.